`--transform id -r`, added to `ant beta:sessions create`, reduces the output to the bare ID of the new Claude Managed Agents session. In Anthropic's `ant` CLI, `--transform` extracts fields from a response with a GJSON path, so `jq` is unnecessary for this step. The create command names the agent with `--agent`, the environment with `--environment-id`, and the session's title with `--title`:

```sh
SID=$(ant beta:sessions create --agent "$AGENT_ID" --environment-id "$ENV_ID" --title "Task" --transform id -r)
```

`$SID` can then be passed as `--session-id` to the event subcommands.